**What decides whether a stored thinking block is still good when I replay it to Claude?**

Three ties decide it on models with preserved thinking, a group that includes Claude Fable 5.1 and Claude Sonnet 5.5. The first is the content ahead of the block: `system`, `tools`, and every earlier message. A change to any of them makes the block fail the prefix check, and the request can get a 400 error. The second is the model, since each Claude model reads thinking blocks from only some other models. Claude Opus 5.5 can't read Claude Fable 5.1's blocks, for example. The third is the account, and it applies to some models only: Claude Sonnet 5.5's blocks are among those tied to an account.